**One shared MCP server, a personal API key for each teammate**

Teammates can all use the same project-scope MCP server in Claude Code while each supplies a different API key. The committed `.mcp.json` file names only an environment variable, for example `${ROOMS_API_KEY}` for a room booking server, so the value has to come from each person's own shell. The variable must be set before Claude Code starts. A teammate therefore runs `export` with a personal key in place of `YOUR_KEY`, then runs `claude`:

```bash
export ROOMS_API_KEY=YOUR_KEY
claude
```